**Skills and MCP compared**

Skills and Model Context Protocol (MCP) are two mechanisms for extending Claude. MCP connects Claude to third-party tools, and skills teach Claude how to use them well. Anthropic's December 19, 2025 article "Extending Claude's capabilities with skills and MCP servers" compares them along six lines.

| | Skills | MCP |
|---|---|---|
| What it is | Procedural knowledge | Tool connectivity |
| What it does | Teaches Claude how to do something | Gives Claude access to something |
| When it loads | On demand, when relevant | Always available once connected |
| Contains | Instructions, scripts, templates, assets | Tools, resources, prompts |
| Token behavior | Loads on-demand, preserving context | Definitions loaded upfront |
| Best for | Workflows, standards, methodology | Data access, API calls, external actions |

Two of these rows describe one contrast from different angles. A skill is brought in when it becomes relevant, and Anthropic describes this as preserving context. An MCP connection stays available from the moment it is made, and its definitions load upfront.

The remaining rows separate method from reach. A skill packages instructions, scripts, templates and assets, and it suits workflows, standards and methodology. An MCP server supplies tools, resources and prompts, and it suits data access, API calls and external actions.

According to Anthropic, skills are not a replacement for MCP, because the two address different problems. MCP supplies the connectivity to external tools and data, and skills supply the procedural knowledge for using that connectivity effectively. In the article's words, "Most powerful workflows use both."